A security operations analyst on the night shift worries that attacks run by software will move faster than she and her colleagues can read alerts. Anthropic's 2026 Agentic Coding Trends Report addresses this mismatch with a prediction titled "Agentic cyber defense systems rise." These are automated agentic systems, built on AI agents, that enable security responses at machine speed. The report says they automate both detection and response, and it gives the purpose as matching the pace of autonomous threats. The prediction sits in Trend 8, which holds that agentic coding improves security defenses while also helping attackers scale their efforts. When the analyst raises the topic with her manager, she can describe machine-speed defense as something Anthropic forecasts for 2026.